A catering company's menu-planning agent keeps a note of each client's tastes. One morning a long note has shrunk to two lines, and the developer wants to know what it said before. He considers copying all the notes to a backup every night.

If the notes live in a Claude Managed Agents memory store (public beta), the history already exists. A memory is one text file in the store, and every mutation to it produces a memory version, an immutable snapshot whose ID starts with `memver_`. Each version has an `operation` of `created`, `modified` or `deleted`, so the first write, the edit that shortened the note and any removal are all recorded. These versions give him an audit trail of the changes, along with point-in-time rollback and redaction.